**Two of my workers sometimes refresh the same user's Claude sign-in token simultaneously. There's a short overlap where the old refresh token still works, isn't there?**

There isn't. With signing in with Claude (beta), every refresh response delivers a new `refresh_token`, and the previous one stops working without any grace period.

Concurrent refreshes are risky for that reason. If one worker's response has already replaced the token and the other then sends the old value, that request might end your newest tokens too. Let only one refresh be in flight at a time, save the returned `refresh_token` as soon as it arrives, and have every worker use that stored value. After a response has given you a replacement, never send the old token again.